policy-monitor is a skill in the AI Governance Legal plugin from the Claude marketplace, and it keeps the user's AI policy current with practice. It works in two ways. One is a weekly sweep of saved AI impact assessments (AIAs), triage results and vendor reviews to find policy drift. The other is a direct query about a proposed new AI practice.